**Q: IT turned on file uploads and downloads for our MCP servers, so I figured my scheduled task in Claude Desktop would just move files on its own. It isn't moving anything. Why?**

It is probably waiting for a user's approval. Claude Desktop v19.56994.1 (2026-12-22) changed the managed settings `mcpFileUploadsEnabled` and `mcpFileDownloadsEnabled`, which allow file uploads to and downloads from managed MCP servers. With that release, Claude began asking once per server before the first file it sends, and before the first file it saves. A scheduled task moves no files until a user approves. The admin setting alone is therefore not enough, and because the question is per server, approving one MCP server does not cover another.